**Looks like `read` is the only built-in tool switched on for the commerce-agents shopping agent. Am I reading the manifest right, and why that one?**

You are reading it right. Of the built-in agent tools on Managed Agents (beta), the manifest for Anthropic's commerce-agents shopping agent enables only `read`. It is there because the platform loads skill bodies with it, and the manifest declares five skills for this agent. The rest of the agent's tools are not built-ins: 13 storefront tools come from the `storefront` MCP server that the business hosts, and 7 presentation tools are custom tools that the host app executes.